`initial_events=[]` has the same effect as leaving the field out when creating a session in Claude Managed Agents (beta). The field, which carries events to send at creation, is optional, and only a list with at least one event starts the agent loop in the create call. The Python SDK request below, using an existing `agent` and `environment`, creates a session whose work starts once a user event is sent afterwards.

```python
session = client.beta.sessions.create(
    agent=agent.id,
    environment_id=environment.id,
    initial_events=[],
)
```

Expect to change most standard session samples on Amazon Bedrock.